Monday morning brings Farida, a tech lead at an online retailer, a familiar list on GitLab: a failing test, a checkout page that became slower after the last release, a feature ticket nobody has picked up, and reviewer comments waiting for answers. She asks which of these an AI in the pipeline could take on.

All four fall within what Claude Code for GitLab CI/CD (currently in beta) can do. In a GitLab pipeline, Claude Code can:

- fix bugs and regressions identified by tests or comments;
- analyze performance regressions and propose optimizations;
- implement features directly in a branch, then open a merge request (MR);
- create and update MRs from issue descriptions or comments;
- respond to follow-up comments to iterate on requested changes.

For the slow checkout page, Farida would receive an analysis and proposed optimizations.